Priya runs infrastructure for a logistics company. Her team already has a tunnel set up with Anthropic, and she now has to tell Anthropic which certificate authority issued her gateway's server certificate. She wants to do that from a provisioning script instead of by hand.

The call she needs is Create Tunnel Certificate in the Claude API. It is a `POST` to `/v1/tunnels/{tunnel_id}/certificates`, and it registers a public CA certificate (the certificate of a certificate authority) on the tunnel named in the path.

```
POST /v1/tunnels/{tunnel_id}/certificates
```

Priya should know before she automates it that this endpoint is part of the Tunnels API, which is in research preview and may change without a deprecation period. Each request also has to carry the header `anthropic-beta: mcp-tunnels-2026-06-22`.